**`programs.efs.status`**

`programs.efs.status` is Anthropic's decision on the entity that a Claude API user profile (beta `BetaUserProfile`) represents, for the Enterprise Frontier Safeguards program. It is `pending` while the decision is awaited, `active` once Anthropic has approved the entity, and `rejected` once Anthropic has declined or has removed the entity from the program. `active` does not mean that any one feature is approved, so the needed feature must be read in `programs.efs.features`. The `programs` object is present when no user-profiles beta header is sent.